After twenty minutes of hunting for an application form, the CTO of a museum audio-guide startup gives up and asks a colleague where to request Anthropic's safeguards program. The guides are generated through Claude Platform on AWS, and the startup is already an approved company.

She doesn't need a form. An approved company doesn't have to request access to Enterprise Frontier Safeguards (EFS) on Claude Platform on AWS or on Claude Models on Google Cloud (Anthropic managed). The exemption is tied to that approved status.

Her starting point is the terms. An admin opens the Claude Console's Grants or Programs page, clicks **Open Verification Portal**, and follows the acceptance instructions for Claude Platform on AWS. The startup then asks its Anthropic account team for the remaining setup steps and waits for confirmation that it can offer EFS to its customers.